Research on investors inside Claude is served by three tools that share the `get_investor_` prefix. One is `get_investor_profile`, another is `get_investor_funding_rounds`, and the third is `get_investor_interest_signals`. They are part of the tool list for Specter, the plugin that the Claude marketplace files under "Company discovery & research" and that covers companies and founders as well as investors.